**The Five Agents of the Brand Voice Plugin, Compared**

Brand Voice is a Claude marketplace plugin for discovering a company's brand voice and applying it to AI-generated content. It includes five agents, which differ in what they work on and when they are meant to be used.

| Agent | What it does | Intended for |
|---|---|---|
| discover-brand | Autonomously searches enterprise platforms for brand-related documents, transcripts and design assets | A user who wants to build brand guidelines but doesn't know where the materials are |
| document-analysis | Analyzes brand documents to extract voice attributes, messaging, terminology and examples | Multiple brand documents, or cross-document pattern recognition |
| conversation-analysis | Analyzes sales call transcripts to extract brand voice patterns, messaging effectiveness and tone variations | Multiple transcripts |
| content-generation | Generates brand-aligned sales and marketing content by applying brand guidelines to specific content requests | Cases such as long-form content or batch generation |
| quality-assurance | Validates content and brand guidelines against brand standards | Checks before output is finalized |

The two analysis agents are split by input. Written brand documents go to document-analysis, and transcripts of sales calls go to conversation-analysis.

The content-generation and quality-assurance agents both deal with content, but in different roles. The first produces sales and marketing material. The second checks it, and it can also check the guidelines themselves. Its review covers four things: compliance, consistency, completeness and open question coverage.